Priya is an Admin of her dental network's Claude Enterprise organization. The director has asked her to "get the health data agreement accepted today," and she assumes her role gives her enough authority to finish it herself.

It doesn't. Only the Primary Owner of a Claude Enterprise organization can accept the Business Associate Agreement (BAA) and enable HIPAA. Other Owners can't complete the flow on the organization's behalf, and neither can Admins, so asking a colleague with the Owner role won't help.

Priya's task is to ask the Primary Owner to sign in and complete enablement. That person starts in Organization settings > Data and privacy, under HIPAA Compliance, and must review the BAA and the Implementation Guide before accepting, because the change can't be reversed from organization settings.